# Case study: a 404, then a 403, from the same Messages call

Priya sends Messages requests to the Claude API with a personal Developer API key, which acts as her and carries her roles. Her code sets `anthropic-workspace-id`, the header that names a workspace.

**First failure.** The response is a 404 `not_found_error` reading ``Workspace `<uuid>` not found.`` She doesn't recognize the identifier, because the message gives the workspace's UUID and not the `wrkspc_` ID she sent. A 404 here means the workspace is outside the key's reach. She considers three causes: the workspace doesn't exist, the key works only in another workspace, or (for a key scoped to the organization) its owner can't access the workspace.

She opens the Workspaces page in the Claude Console (`platform.claude.com/settings/workspaces`), whose **ID** column lists workspaces along with the default one, and her ID is there. Had she checked with List Workspaces in the Admin API, the default workspace would have appeared only with `include_default=true`.

The cause is scope. Her key is limited to one workspace, and the header names a different one. Such a key may skip the header entirely, but a header that is sent has to match the key's own workspace.

**Second failure.** She retries with her organization-scoped key and gets a 403 `permission_error`: `The account linked to this API key does not have permission for this endpoint.` This time the problem is her role in the named workspace. She holds Workspace Billing there, and neither Workspace Billing nor Workspace User can send Messages requests. An organization admin can change her role.